**The `tab_id` requirement**

`tab_id` identifies a browser tab in the input of some members (browser actions) of the SDK browser toolset, which is in beta for Python and TypeScript. When you write a driver by subclassing `BetaAbstractBrowserToolset20260801`, every member that accepts `tab_id` must carry out its action on the tab it names. The requirement covers all such members, with no exceptions.